**Wrapping `Sessions.Resources` in a Go helper. Can `Add`, `List` and `Delete` share one signature that takes a session ID?**

Two of them can. In the Anthropic Go SDK, `client.Beta.Sessions.Resources.Add` and `List` take the Claude Managed Agents session ID as their positional argument after the context. `Delete` is shaped differently: its positional argument is the resource ID, the one prefixed `sesrsc_` that `Add` returns, and the session ID travels in the params struct as `SessionID`.

Your detach helper therefore needs both IDs:

```go
// session ID is positional
listed, err := client.Beta.Sessions.Resources.List(ctx, session.ID, anthropic.BetaSessionResourceListParams{})

// resource ID is positional; the session goes in the params
_, err = client.Beta.Sessions.Resources.Delete(ctx, resource.ID, anthropic.BetaSessionResourceDeleteParams{
    SessionID: session.ID,
})
```